Is traffic from a given Claude API key landing in the organization's default workspace? Take the workspace ID from the `anthropic-workspace-id` header of one of its responses and look it up using an Admin API key. A result containing `"name": "Default"` means the request ran in the default workspace. The endpoint for this lookup is Get Workspace in the Admin API.